**Representative, missing, irrelevant: three things to check**

Test cases for a Claude app can go wrong by looking unlike real traffic, by omitting an obvious scenario, or by spending slots on situations nobody cares about. Spotting any of these requires the text of the cases themselves, which is why a description of the set is no substitute. Cases drawn from production add a separate question: may these particular inputs be kept in the repository? Putting all of this to the app's owner is the input review in the `/claude-api build-eval` workflow.